**What a chat interface can still send once the money runs out**

Picture a chat interface that forwards each thing a user types to a Claude Managed Agents (beta) session. After the session's spending at list prices reaches or passes its budget, the next `user.message` comes back as a 400 error that spells out which events remain allowed. New work is blocked, while work in progress can be wrapped up. The interface may approve or answer a pending tool call, or interrupt, using `user.tool_confirmation`, `user.tool_result`, `user.custom_tool_result` or `user.interrupt`. Nothing outside those four gets through at the cap.